**Absent, `null`, `""`: three states. How does each one land in an Access Transparency leaf?**

That depends on whether the field is required or optional. A leaf is the versioned canonical JSON form of an Activity Feed event in Anthropic's transparency log, which is in beta.

| Served value | Required field | Optional field |
| --- | --- | --- |
| Key absent | written as `null` | no key |
| `null` | written as `null` | no key |
| Empty string | `""` | `""` |

Suppose an event arrives without `workspace_id` and with `user_profile_id` set to `null`. The leaf contains `"workspace_id":null`, since that field is required, and has no `user_profile_id` key, since an optional field is never `null` in a leaf. Keep empty strings as they are, because `""` and `null` are distinct values.